Burak Scott teaches high-school economics and has a student-level confusion of his own about conditional probability that he cannot name. Quick answers restate the rule without spotting what he has backwards, and he would like to see how the diagnosis is reached.

Extended Thinking in Claude suits this. It gives Claude Opus 5.5 room to reason step by step before it replies. Finding a hidden misconception requires careful reasoning about how a person's knowledge is structured, and the added depth makes that diagnosis more precise. Burak can also see Claude's thinking process as it works through his answers. The feature is optional for a learning diagnostic, so he can use it for this session or go without it, describing the concept and what he already understands either way.